**When my MCP server gets a cancel, do I send back an error saying "cancelled" or what?**

Send nothing for that request. The Model Context Protocol (MCP) specification, version 2026-07-28, lists three things a server SHOULD do on receiving a cancellation notification (`notifications/cancelled`): stop processing the cancelled request, free the resources associated with it, and not send a response for it.

A "cancelled" error reply would go against the third point, and the client SHOULD ignore any response to a cancelled request that arrives afterward anyway. There are exceptions to stopping: a server MAY ignore the notification if the request is unknown, has already completed, or cannot be cancelled.